Copying each MCP server's hostname into the `allowed_hosts` list is one way to connect an agent to its servers under `limited` networking in Claude Managed Agents (beta). A single switch is the alternative: it permits outbound traffic to the MCP server endpoints that are configured on the agent, beyond the listed hosts. The switch is off by default (`false`), so it has to be turned on deliberately in the cloud environment's `networking` config. Its name is `allow_mcp_servers`, which appears as `AllowMCPServers` in Go, `AllowMcpServers` in C#, `allowMCPServers` in PHP and `allowMcpServers` in Java.